If the job that calls Claude runs only on pushes to `main`, its Anthropic federation rule (the Workload Identity Federation resource that decides which GitHub Actions runs can authenticate) has no reason to contain a wildcard. Spell out the repository and branch in full: `repo:your-org/your-repo:ref:refs/heads/main`. The exception is a workload whose rule has to accept several event types from that one repository. There you may widen the pattern to `repo:your-org/your-repo:*`, provided you also constrain the token's `ref` claim through `claims.ref`. Both patterns go in the rule's `subject_prefix` field, which should stay as specific as the workload allows.